Vaults in Claude Managed Agents store credentials for third-party services so that sessions can reference them by ID. They are offered through the Managed Agents API on three platforms: the Claude API, Claude Platform on AWS, and Claude Models on Google Cloud (Anthropic managed). The status is beta on each of the three.